The TLS session of a Claude Enterprise MCP tunnel is encryption from Anthropic to the organization's proxy, and it covers that hop alone. The hop carries MCP requests and the credentials inside them. A system that merely forwards or logs this hop, such as Anthropic's content delivery network (CDN), can't read the requests or their credentials there. The session also means that a routing fault can't send a request to another customer's proxy.